**My Java tool returns its text through `ofString()`. I figured the runner would let me tag the whole tool result for caching afterwards. How?**

It doesn't offer that. The tool runner (beta) in the Claude Java SDK, which runs tools when Claude calls them, does not currently support setting `cache_control` on the outer `tool_result` block.

Change what the tool returns instead. Build the `BetaToolResultBlockParam.Content` with `ofBlocks()` in place of `ofString()`, so the result is a list of content blocks. Create the text block with `BetaTextBlockParam.builder()` and call `.cacheControl(BetaCacheControlEphemeral.builder().build())` on that builder. The prompt caching marker then sits on the inner text block.